# Post-incident review: a near-cap alert that missed two members

**Setting.** A hypothetical Claude Enterprise organization runs a Python SDK job meant to warn administrators before a member's spend cap blocks them. It uses the Usage and Cost Analytics API and the Spend Limits API (Claude Enterprise only).

**What worked.** The job collected month-to-date spend and then looked up caps for the biggest spenders in batches:

```python
cost_rows = client.beta.organization.analytics.cost.list(
    starting_at="2026-06-01T00:00:00Z",
    actor_types=["user_actor"],
    group_by=["actor"],
    limit=1000,
)

effective_limits = client.beta.organization.spend_limits.effective.list(
    user_ids=["user_01AbCdEfGh", "user_01JkLmNoPq"], limit=100
)
```

**Fault 1.** The author expected the effective-limits call to return only members above 80 percent and wrote no comparison. The API has no filter for the ratio of `period_to_date_spend` to `amount`. The division and the threshold test belong to the job, so a member at 91 percent was never marked.

**Fault 2.** A later patch added the division but skipped rows with `null` and rows with `"0"` alike. Those values mean different things:

| `amount` | Meaning | Handling |
| --- | --- | --- |
| positive | the cap | divide `period_to_date_spend` by it |
| `null` | unlimited | no ratio to compute |
| `"0"` | included usage only | count as at the limit already |

A member with `"0"` therefore dropped out of the report.

**Fix.** The job now branches on the three cases and flags anyone at or above the threshold.

**Follow-up for flagged members.** An administrator chooses among three responses: raise the cap through `POST /v1/organizations/spend_limits`, approve the member's pending increase request if there is one, or get in touch with the member.